`CLAUDE_CODE_DISABLE_BG_SHELL_PRESSURE_REAP` is the Claude Code environment variable that turns off memory-pressure reaping of background shell commands. Claude Code 2.1.193 added that reaping as an automatic behavior, and it applies to background shell commands that are idle. Setting the variable to `1` disables it:

```
CLAUDE_CODE_DISABLE_BG_SHELL_PRESSURE_REAP=1
```